**Code review: a feature gate for async tools in Python**

A service on the Claude API decides per model whether to run slow custom tools asynchronously, meaning that it answers the call right away and sends the outcome later. The submitted gate was this:

```python
def use_async_tools(model_id: str) -> bool:
    return model_id.startswith("claude-opus")
```

**Comment 1: the prefix test is wrong.** The Claude API supports async tools on 14 models: Claude Haiku 5.5; Claude Sonnet 5, 5.5 and 5.6; Claude Opus 4.8, 5, 5.5 and 5.6; Claude Fable 5, 5.1 and 5.2; and Claude Mythos 5, 5.1 and 5.2. The test rejects ten of them. The Models API answers the question directly before any request is sent:

```python
def use_async_tools(model_info: dict) -> bool:
    # model_info: the model's entry from the Models API
    return model_info["capabilities"]["async_tools"]["supported"]
```

**Comment 2: other platforms.** That check is for the Claude API. Claude Models on Google Cloud, whether Anthropic managed or Google managed, and Microsoft Foundry (hosted on Anthropic) list the same 14 models. The remaining platforms have lists of their own.

**Comment 3: gate both parts.** The Messages API pattern consists of declaring the wait tool in `tools` and answering the slow call with a `tool_result` block whose `status` is `"running"`. The wait tool is the one Claude calls when it has nothing else to do until a result arrives. Put both parts behind the gate.

**Comment 4: record the data terms.** A `/v1/messages` request with either the wait tool or `status: "running"` tool results falls under the async tools terms. It is not HIPAA eligible. It is eligible for zero data retention, with restrictions for Covered Models and not on a message thread.